A front-end developer tests a Claude browsing agent on her laptop, and the clicks keep landing away from the buttons. Her code captures the entire scrolling page at the display's higher pixel density.

The beta browser toolset (`browser_toolset_20260801`) in the Anthropic Python SDK defines coordinates as viewport pixels, in the frame of a full-viewport screenshot. The viewport is the visible area of the page. An image of the full page, or one taken at another scale, does not match that frame.

Her driver's `screenshot` member should capture the viewport, not the full page, at device scale factor 1. If she keeps a different scale, she has to scale the coordinates herself. Size needs attention as well: the SDK never resizes an image, and the API rejects one that exceeds the model's image limits.